**/ankra-connect-app**

`/ankra-connect-app` is a slash command provided by the Ankra plugin for Claude, the marketplace plugin for building, shipping and operating Kubernetes with Ankra. It connects an application to a platform service that already exists, together with that service's secrets. The examples in its description are LiteLLM, Harbor, a database and an internal API.

```
/ankra-connect-app
```